**What an approved eval estimate covers**

An approved cost estimate for a Claude app's eval covers exactly the case count and rep count (repetitions per case) that appear in its formula. Those counts are the ones that get run. If either changes, the estimate is presented again with the new numbers. Once the full run has completed, the projected cost is replaced by the measured cost in every place where the projection was written down.